# Design note: why the TypeScript checkpointing demo is built in two queries

The Claude Agent SDK's interactive file checkpointing demo needs the SDK installed and one small utility file, `utils.ts` (`utils.py` in the Python version). The agent writes doc comments into the file, the script asks whether to rewind, and answering yes returns the file to its original state.

**One options object.** The script defines its configuration once and passes it to `query()` from `@anthropic-ai/claude-agent-sdk`:

```typescript
const opts = {
  enableFileCheckpointing: true,
  permissionMode: "acceptEdits" as const,
  extraArgs: { "replay-user-messages": null }
};
```

**A guarded first query.** The first `for await` loop collects `checkpointId` (the first user message's UUID) and `sessionId`. It sits in try/catch because a single-shot `query()` throws once it has yielded an error result. By then the loop has stored both values. The exception is a connection or process failure, which yields no result message.

**A second query for the rewind.** The user answers after the first run has ended, so the script resumes the session:

```typescript
const rewindQuery = query({
  prompt: "",
  options: { ...opts, resume: sessionId }
});

for await (const msg of rewindQuery) {
  await rewindQuery.rewindFiles(checkpointId);
  break;
}
```

An empty prompt serves to open the connection. Reusing `opts` keeps checkpointing on, and `break` ends the loop once the files are restored.

**Visible results.** Run `npx tsx try_checkpointing.ts` (or `python try_checkpointing.py` for the Python version) in the directory containing the utility file. With that file open in an editor, the doc comments show up in real time and disappear when the rewind is chosen.